**Fragments or parsed input? Tool arguments in a streamed Ruby response**

Suppose a meeting-room app gives `claude-opus-5-6` a booking tool through the Claude API, and a user asks for a room on Friday. Claude responds with a tool call, and the arguments of that call are its *tool input*. With the Anthropic Ruby SDK, a streamed request makes this input available twice over, once in pieces and once whole.

The pieces come first. Iterating `stream.each` on a new stream created with `tools:` produces the raw events along with helper events added by the SDK. One helper class, `Anthropic::Streaming::InputJsonEvent`, carries a fragment of the input in its `partial_json` field. Testing each event with `is_a?` separates these from everything else, and printing them lets the user watch the booking details being written.

The whole version comes at the end. Among the content blocks of `stream.accumulated_message`, those with `block.type == :tool_use` hold the arguments, already parsed, in `block.input`.

```ruby
stream = client.messages.stream(
  model: :"claude-opus-5-6",
  max_tokens: 64000,
  tools: tools,  # the app's tool definitions
  messages: [{ role: "user", content: "Book a room for six on Friday" }]
)

stream.each do |event|
  print(event.partial_json) if event.is_a?(Anthropic::Streaming::InputJsonEvent)
end

stream.accumulated_message.content.each do |block|
  puts block.input if block.type == :tool_use
end
```

A developer who has seen only the first loop may start building a buffer that concatenates the fragments and hands them to a JSON parser. That work is unnecessary. The fragments suit a progress display, while the code that actually reserves the room can take `block.input` from the second loop.